**Struct is ready. What turns it into a tool on the request?**

*I have this, and I assumed the struct's name becomes the tool name:*

```rust
#[derive(serde::Deserialize, schemars::JsonSchema)]
struct GetWeather {
    /// The city to look up
    city: String,
}
```

You supply the name yourself. In the Anthropic Rust SDK, `Tool::for_type` takes the input type as its type parameter and the tool's name as its argument. Chain `.description()` to say what the tool does, then attach it with `.add_tool()` on the parameter builder:

```rust
let tool = Tool::for_type::<GetWeather>("get_weather").description("Get the weather in a city");
let params = MessageCreateParams::builder()
    .model(Model::ClaudeOpus5_6)
    .max_tokens(1024)
    .add_tool(tool)
    .messages([MessageParam::user("What's the weather in Paris?")])
    .build();
```

Set up dependencies with `cargo add anthropic schemars serde --features anthropic/schemars,serde/derive`. The SDK is in beta, so pre-1.0 minor releases can break compatibility.